To attribute third-party software that may be contained in portions of the product, Anthropic's anthropics/skills repository on GitHub keeps a file called THIRD_PARTY_NOTICES.md, organized by license. Under the heading for the MIT-CMU License (HPND), it credits copyright to Fredrik Lundh and contributors (1995-2011), Secret Labs AB (1997-2011), and Jeffrey A. Clark and contributors (2010). The component that these holders are credited for is Pillow, listed at version 11.3.0.